At a media company, the analyst who runs the security tooling has two questions about Claude Enterprise. Can her tool look at what employees type to Claude, and can it look at an action before Claude carries it out? Inference hooks, which connect Claude to an organization's data security tools, come in two kinds that match those questions. Prompt hooks send prompts from supported Claude products to the organization's security tool for a check. Pre-tool-call hooks check tool calls in supported Claude products before they run. Anthropic's November 5, 2026 announcement made both kinds generally available. Both apply to supported Claude products, so the analyst should plan around that condition instead of assuming every product is covered.